The S&P Global funding-digest skill tells Claude to center the deals table horizontally and never left-align it to the slide edge. The position is `x = (slideWidth - tableWidth) / 2`, passed to `slide.addTable` in pptxgenjs. With the skill's 16:9 slide width of 13.33", a 12" table gets `x = 0.67` and a 12.5" table about 0.42". When the `colW` column widths change, `TABLE_X` is recomputed from `(SLIDE_W - sum(colW)) / 2`.

```javascript
const SLIDE_W = 13.33;
const TABLE_W = 12.5;
const TABLE_X = (SLIDE_W - TABLE_W) / 2;

slide.addTable(tableRows, {
  x: TABLE_X,
  y: tableY,
  w: TABLE_W,
  colW: [1.8, 0.9, 0.9, 0.9, 1.0, 1.1, 1.2, 1.6, 0.7],
});
```